A helpdesk integration at a publishing house mirrors employees' asks for more Claude spending as tickets. Its developer planned a "reopen" button for rejected asks and assumed rejected people must wait before trying again.

The Spend Limits API for Claude Enterprise organizations models these asks as spend limit increase requests, and their lifecycle rules out both assumptions. A request's `status` is `pending`, `approved`, or `denied`. Both `approved` and `denied` are terminal, so there is nothing to reopen. Each member holds at most one `pending` request at a time, and a `pending` request is the only thing that blocks a new one. A member whose request was denied can send another right away.

The integration closes a ticket for good once its status leaves `pending`, expects no more than one open ticket per member, and opens a fresh ticket for each new request.